A claude.ai export can arrive as one `.zip` file or as several. In both cases Claude Desktop on third-party (3P) takes it in a single selection: download all of the files, then pick them together in the **Import from Claude** wizard. The control for this is **Choose file…**, in the **Chats** step. It can't be used when the managed configuration lists permitted organizations with `allowedOrganizationUuids`, because that setting limits import to signing in to claude.ai.